**Cost per task across Opus 5.5, Sonnet 5.5 and Haiku 5.5**

Opus 5.5 cost $0.0377 per task at medium effort in the Claude Cookbook's latency eval of November 2, 2026. At the same effort, Sonnet 5.5 cost $0.0184, about 2x less, and Haiku 5.5 cost $0.0023, about 16x less. Cost fell steadily with model size, but accuracy and latency did not. Haiku 5.5 at medium was more accurate than Sonnet 5.5 at medium (96.0% against 94.4%) and slower at the median (4.0s against 3.5s).